**I pasted our sandbox settings into the JSON on the admin console's Claude Code page, so the sandbox should be on for everyone now. Correct?**

Not from the JSON alone. The sandbox settings in the JSON on the Enterprise Admin Console's **Claude Code** page can't turn the sandbox on. The Claude Code sandbox and the hosts it allows are set with **Allowed egress hosts**, a field on the **Capabilities** page. List your hosts in that field, and include no `*` entry. Sandbox restrictions such as `sandbox.filesystem.denyRead` still go in the JSON. Like other console settings, these apply in the terminal and in VS Code only while the developer is signed in to your organization.